`anthropic-version`, `anthropic-beta` and `anthropic-workspace-id` are the three headers listed for the Claude API's beta Run Deployment Now endpoint (`POST /v1/deployments/{deployment_id}/run`), and all three are marked optional. `anthropic-version` takes a string, and so does `anthropic-workspace-id`. `anthropic-beta` differs from the other two, because it takes an array of `AnthropicBeta` values rather than a single string.